**I assume query-atlas answers questions by generating SQL against the plant model?**

It uses Cypher, not SQL. The `query-atlas` component of the Timebase Atlas plugin, listed on the Claude marketplace, answers questions by writing Cypher queries and running them with `ExecuteCypherQuery`. It works on a compiled Timebase Atlas domain. The kinds of question named in the listing include what exists in the domain, what is connected to what, and impact traces in both the upstream and downstream directions. Timebase Atlas is described in that listing as a knowledge graph for industrial data.